**From a full quarter of purchases to five printed rows**

Finding the five highest-revenue customers does not require every purchase row to enter the model's context. A model such as `claude-opus-5-6` can fetch the rows in a Python script, sort them by `revenue`, keep the first five and print those. The `query_database` tool is awaited as a function with a dict argument, and `json.loads` turns its string result into data.

```python
import json

rows = json.loads(await query_database({'sql': '<sql>'}))
top_customers = sorted(rows, key=lambda x: x['revenue'], reverse=True)[:5]
print(f'Top 5 customers: {top_customers}')
```

This Claude API pattern is programmatic tool calling, which requires code execution version `code_execution_20260120` or later.